**Which beta message type accepts `ClearAt` or `OutputConfig` in C# and Go? (Claude API)**

Only a system message does, in the SDK majors for API version `2026-10-21`. If C# or Go code set either field on a `BetaMessageParam`, that code has to change for C# v13 or Go v2, since the fields are no longer on that type. Go projects should also search for identifiers beginning with `BetaMessageParamClearAt` and change the prefix to `BetaSystemMessageParamClearAt`, for the type and its constants alike. In both languages, the type to set the fields on is `BetaSystemMessageParam`.